**The EFS ingest role has `kms:Decrypt`. Doesn't that mean it can read everything in the bucket?**

It has no `s3:GetObject` grant, so it cannot fetch objects. In the Terraform setup for Claude Platform's Enterprise Frontier Safeguards (EFS) customer-held S3 bucket, the `ingest` role is the one through which Anthropic writes retained data. Its policy, `anthropic-ingest`, allows just three S3 actions: `s3:PutObject`, `s3:AbortMultipartUpload` and `s3:ListMultipartUploadParts`. They apply under `slab/`, `media/`, `safeguards-data/slab/` and `safeguards-data/media/`.

The KMS grant is limited to the bucket's key and works only through S3:

```hcl
{
  Sid       = "EncryptThroughS3"
  Effect    = "Allow"
  Action    = ["kms:GenerateDataKey", "kms:Decrypt"]
  Resource  = aws_kms_key.retention.arn
  Condition = { StringEquals = { "kms:ViaService" = local.s3_via_service } }
}
```